**The reason behind the rule: four instructions for a Claude Enterprise MCP tunnel on Kubernetes**

Several preparation steps for the tunnel's Helm install follow directly from how the stack behaves.

| Instruction | Why it exists |
| --- | --- |
| Confirm that the cluster's network plugin enforces NetworkPolicy | The stack's proxy never authenticates its caller |
| Have an Owner check the tunnel ID and domain | The setup component can't detect a wrong domain |
| Skip `NO_PROXY` on a network with a forward proxy | Only connections to Anthropic use the forward proxy |
| Don't reuse an existing install's name | Doing so can replace the running stack |

**Enforcement.** Any process with a path to the proxy has a path to your MCP servers. The chart's NetworkPolicy blocks all ingress to the pods, yet it does so only where the plugin enforces it.

**The Owner's check.** An Owner or Primary Owner compares the values with the tunnel's page in claude.ai. They appear in `values.yaml` for Helm and in `.env` for Docker Compose.

**Proxy variables.** `HTTPS_PROXY` carries the forward proxy's address, and that address begins with `http://`. Leave `HTTP_PROXY` unset.

**Names.** The setup steps call the install `mcp-tunnel`. A different name, which still contains `mcp-tunnel`, is needed when a stack already runs in that namespace or when you want another release name. With Argo CD, it's also needed when an Application or an earlier install's namespace has the name, unless you're reusing your files after a compromise. The chosen name then replaces `mcp-tunnel` in every step and command for that install, the namespace included.